Back from two weeks of leave, a partner can't remember which client he left selected, and he wonders whether some hidden file tracks it.

No such file exists. In the product-legal plugin of Anthropic's `anthropics/claude-for-legal` repository, the single source of truth for the active matter is the `Active matter:` line under `## Matter workspaces` in the practice-level CLAUDE.md, located at `~/.claude/plugins/config/claude-for-legal/product-legal/CLAUDE.md`. Reading that line answers his question.

Two subcommands of the `matter-workspace` skill exist to set it. `switch` edits the line to point at the matter named by its slug (short name), and `none` detaches from any matter:

```
/product-legal:matter-workspace switch zenith-renewal
/product-legal:matter-workspace none
```

After `none`, the value of the `Active matter:` line is `none — practice-level context only`.